`branding_name_tag` is the resource name in three Zoom webinar OAuth scopes listed by the Zoom plugin's granular-scopes reference, kept in Anthropic's knowledge-work-plugins repository. `webinar:write:branding_name_tag` creates a webinar's branding name tag, `webinar:update:branding_name_tag` updates one and `webinar:delete:branding_name_tag` deletes one. A related branding scope, `webinar:delete:branding_virtual_background`, covers deleting a webinar's branding virtual backgrounds. Every one of these four scopes also has `:admin` and `:master` variants.